A computational biologist who works in R has a file of genomic coordinates from an open-chromatin experiment and wants to relate those regions to known human genes. The file came from nf-core/atacseq 2.1.2, and the bio-research plugin's reference for that pipeline (anthropics/knowledge-work-plugins) gives code for downstream annotation:

```r
library(ChIPseeker)
library(GenomicRanges)
peaks <- import("consensus_peaks.bed")
peakAnno <- annotatePeak(peaks, TxDb = TxDb.Hsapiens.UCSC.hg38.knownGene)
```

The code loads `ChIPseeker` and `GenomicRanges`, reads the peaks with `import`, and annotates them with `annotatePeak`, using `TxDb.Hsapiens.UCSC.hg38.knownGene` as the `TxDb` argument. The result is stored in `peakAnno`. The input, `consensus_peaks.bed`, holds the peaks merged across replicates, and the pipeline writes it to `macs2/narrowPeak/consensus/` in the results folder.